After editing four of his porting rules, Daniel wants to confirm the fixes hold, and his first thought is to rerun the test on the same files as before.

With Anthropic's Claude Code Migration Kit, he re-pastes the stress-test prompt, `prompts/03-stress-test.md`. When round-1 artifacts exist under `migration/stress-test/`, it resumes from disk state, skips the settings check and the file selection, and runs a re-round. That means one more bakeoff on fresh files, weighted toward the rulebook sections that just changed, because re-running the same files "only proves the patch." The pilot also runs against the amended rules.

If the same rule section gets re-amended twice, the run stops early, since that needs Daniel's decision rather than a third wording. Otherwise it ends at the same gate with the amendment queue, adherence findings and the round-over-round delta.